**Worked Example: Debugging Zoom Virtual Agent in an Android WebView**

Suppose a developer embeds Zoom Virtual Agent in an Android app through a WebView, a browser view inside a native app, and meets three faults in turn. Each one matches an entry in the Virtual Agent troubleshooting guide of the Zoom plugin, found in Anthropic's knowledge-work-plugins repository.

**Fault 1: the SDK object is missing.** The developer's code finds that `window.zoomCampaignSdk` is undefined. The guide treats this as the sign that the SDK is not ready. Following it, the developer moves the integration logic so that it is registered only after the `zoomCampaignSdk:ready` event. If `waitForReady()` is available, the developer uses that, since the guide prefers it.

**Fault 2: nothing is displayed.** The campaign has been configured, yet it does not show. Because the app uses an Android WebView, the developer confirms that campaign targeting includes mobile, a check that applies equally to an iOS WebView. The developer also validates the style/config API network responses, which is the guide's other check for this problem.

**Fault 3: links act unpredictably.** The app opens URLs through the legacy `openURL` command path. The guide files this under deprecated URL command usage and says that the path behaves unpredictably across versions. The developer replaces it with what the guide recommends, which is DOM links carrying `target="_blank"` or calls to `window.open`, together with explicit native navigation handlers.